Step 1 of the Task 4 (Chart Generation) workflow in the initiating-coverage skill, from `anthropics/financial-services`, sets up the Python environment. It installs five libraries:

```bash
pip install matplotlib seaborn pandas numpy plotly
```

It then opens the script with a header that imports matplotlib.pyplot, seaborn, pandas, numpy and the `Rectangle` class from `matplotlib.patches`, and that silences warnings:

```python
import matplotlib.pyplot as plt
import seaborn as sns
import pandas as pd
import numpy as np
from matplotlib.patches import Rectangle
import warnings
warnings.filterwarnings('ignore')
```